**Demonstrating the reasoning, not only the answer**

When Claude should reason in steps before writing SQL, the solved cases in the prompt can display that reasoning too. Each case pairs a question with numbered steps (the table to use or tables to join, the keys to match, the filter, the value to return) and ends with the finished query. The chain-of-thought prompt in the Claude Cookbook's "Text to SQL with Claude" guide of September 23, 2024 formats its few-shot cases this way, wrapping `<query>`, `<thought_process>` and `<sql>` inside `<example>` tags.

```text
<example>
<query>What is the average salary of employees hired in 2022?</query>
<thought_process>
1. We need to work with the employees table.
2. We need to filter for employees hired in 2022.
3. We'll use the YEAR function to extract the year from the hire_date.
4. We'll calculate the average of the salary column for the filtered rows.
</thought_process>
<sql>SELECT AVG(salary) FROM employees WHERE YEAR(hire_date) = 2022;</sql>
</example>
```